# Customer and Agent in the Zoom Cobrowse SDK: A Comparison

A Zoom Cobrowse SDK session involves a customer and an agent. The cobrowse guide in the Zoom plugin for Claude gives them different ways of taking part and the same authentication method.

| Aspect | Customer | Agent |
|---|---|---|
| How the role takes part | Integrates the SDK into their website | Uses an embedded iframe to interact with the customer |
| `role_type` in the token payload | `1` | `2` |
| `role` in the token request | `1` | `2` |
| Sample `user_id` in the guide | `user1_customer` | `user2_agent` |
| Sample `user_name` in the guide | `customer` | `agent` |

**What the roles share.** Both need a JSON Web Token (JWT), and every token uses the header `{"alg": "HS256", "typ": "JWT"}`. The payload varies by role, but six fields are required in either case:

- `app_key` holds the Zoom SDK Key. The API Key does not belong here.
- `role_type` states the role, 1 for customer or 2 for agent.
- `iat` is the token's issue timestamp in epoch time.
- `exp` is its expiration timestamp in epoch time.
- `user_id` is a uniquely identifiable user ID.
- `user_name` is the user's name, limited to 80 characters.

**How each role gets its token.** Tokens come from a token server. The caller sends a POST to the server's base URL with a JSON body containing `role`, `userId` and `userName`, and the server replies with a JSON object whose `token` field holds the JWT. The request names differ from the payload names: the request uses `role`, `userId` and `userName`, while the token contains `role_type`, `user_id` and `user_name`.